**A finished plan is not proof of successful work in Managed Agents**

When a workflow run in the beta Claude Managed Agents API reaches the end of the program that its agent wrote, the API records only that the program finished. Whether the background work achieved its goal is a separate question, which this result leaves unanswered. The finished state is reported on the run's `workflow_run.status_ended` event, where `result.type` is `completed` (`BetaManagedAgentsWorkflowRunResultCompleted`).